**`thinking_mismatch_allowed` under `"between_tools"`**

`thinking_mismatch_allowed` marks a replayed `thinking` block that failed the prefix check, the test of whether the conversation before the block is unchanged. It remains available on Claude Sonnet 5.5 with thinking type `"between_tools"`, even though that type rejects `block_binding` with a 400. Sending the preserved-thinking beta header alone is enough: on a Claude API request that gets no error, the failed blocks are listed under this name.